Halfway through connecting GitLab pushes to Claude, an administrator at a media company was called into a meeting and closed the browser tab. The on-screen secret she needed to paste into GitLab is gone.

That value was the webhook token for a GitLab-synced plugin marketplace, the beta feature that distributes plugins from GitLab to a Claude Team or Enterprise organization. Claude shows the token only once, when it can't create the webhook itself, so she needs a replacement. She opens "Configure webhook" from the marketplace's menu, clicks "Remove webhook," and then clicks "Enable webhook" to get a new token.

The old token stops working. She completes the setup with the new one under Settings > Webhooks in the GitLab project, where she also enables Push events and saves.